**`find_one_by` on the Claude Tag workspace data source**

`find_one_by` is how the `anthropic_beta_claude_tag_slack_workspace` data source in Anthropic's Terraform provider turns Slack's own workspace ID into the workspace's `slws_` ID. The workspace resource uses the result as its `id`.

```hcl
data "anthropic_beta_claude_tag_slack_workspace" "main" {
  find_one_by = {
    slack_workspace_id = "T01ABCD2EFG"
  }
}

resource "anthropic_beta_claude_tag_slack_workspace" "main" {
  id = data.anthropic_beta_claude_tag_slack_workspace.main.id

  settings = {
    enabled = true
  }
}
```

Here `enabled = true` turns Claude on in every channel that doesn't set its own value. The first apply clears omitted workspace settings irreversibly. The Claude Tag API behind it is a Claude Enterprise-only beta.